Input token usage on the Claude API can reflect a search that happened earlier in a conversation, even in a turn where Claude runs no new search. The reason is how the web search tool's results are metered: they count as input tokens in subsequent conversation turns, just as they do while Claude continues to search inside the current turn.